The volunteer coordinator app at a food bank network reruns its "add Claude to this Slack channel" step whenever someone edits a form, including for channels added months ago. After one rerun is rejected, the developer worries that the channel's earlier configuration was wiped.

With the Claude Tag API (beta, limited to Claude Enterprise organizations), a Set Up Slack Channel request sent for a channel that is already set up behaves as an update, and the errors it returns are an update's errors. When such a request is refused, the channel holds on to what it had stored. The one exception is the reply mode exception, which applies after a `409`. The app's handler should therefore expect update errors on these reruns, and it has no need to restore the previous settings after an ordinary refusal.